**Checking when a new Managed Agents deployment will fire**

After creating a scheduled deployment in the Claude Managed Agents beta, a developer can confirm that the cron expression and time zone give the intended times by reading the creation response. The next fire times appear in `schedule.upcoming_runs_at`. That same CreateDeployment response reports the deployment's state in `status` and has a field for the reason behind a pause, named `paused_reason`.